Two references need updating in client code after a Claude message thread has been summarized by threshold compaction (beta, on the Claude API, Claude Platform on AWS, and Claude in Microsoft Foundry) and recreated from that summary. The point for continuing becomes the `id` of the new thread's first response. The point for replaying after a 404 error becomes the new start of the local history, namely the `assistant` message with the `compaction` block.